`client.messages.count_tokens` is the method in Anthropic's Python SDK that counts the input tokens of a Claude message before it is sent. It is called on an `anthropic.Anthropic()` client. This example passes a model, a system prompt and one user message:

```python
client = anthropic.Anthropic()

response = client.messages.count_tokens(
    model="claude-opus-5-6",
    system="You are a scientist",
    messages=[{"role": "user", "content": "Hello, Claude"}],
)

print(response.json())
```

The printed output is `{ "input_tokens": 14 }`.